# Design note: sessions, overrides and Terraform ahead of a model retirement

Our application uses Claude Managed Agents (beta), with agents defined through the Terraform provider and sessions that users return to over time. This note records how we handle the retirement of a model we depend on.

**Ownership.** Migration is our job. Managed Agents leaves agents on the model they were given, so agents, agent lists, sessions and scheduled deployments all need our attention before the date shown on the Model deprecations page.

**The agent definition.** The new `model` object goes into the agent's Terraform resource. A change made outside Terraform would not last, because the following `terraform apply` restores the model described in the resource.

**Existing sessions.** A session that has been created cannot switch models. If its agent's model is retired, each new turn fails and emits a `session.error` event of type `model_request_failed_error`. Our client therefore creates a new session with the updated agent instead of sending further turns to the old one, and we schedule that changeover before the retirement date.

**Session overrides.** An override sets the model at session creation. Two rules govern how it interacts with retirement. Naming a retired model in an override, or setting one on an agent, returns a 400 error. Naming a supported model in an override replaces the agent's retired model, for that session. The second rule lets us start a working session from an agent whose own model has been retired, while the agent definition still needs its update for sessions created without the override.